**Q: The person who built our most-used skill is leaving next month. It's published in our Claude org library. We've been told it disappears with their account, so should someone download and re-upload it?**

What you were told is mistaken. In a Claude Team or Enterprise organization, skills and plugins published to the organization library are managed by the organization. If the author leaves, the published item stays in the library, so no re-upload is needed to keep it there.

You can find it on the "Inventory" tab in Organization settings > Plugins & skills, which lists every approved item. The menu button at the end of its row lets you view its details, files, and version history.